**`max_concurrent_calls` works in two helpers**

`max_concurrent_calls` (TypeScript: `maxConcurrentCalls`; Go: `MaxConcurrentCalls`) sets how many tool calls of a session can run at the same time on a self-hosted Claude Managed Agents worker (beta). `EnvironmentWorker` accepts it, and the session tool runner, `client.beta.sessions.events.tool_runner()`, takes the same option. The default is 1, so calls run one at a time. A higher value lets calls from different session threads run concurrently, which means your tools must be safe to call concurrently.